**Plain text or text blocks: writing system instructions for Claude in C#**

One short sentence of instructions and a structured list of blocks are both valid system prompts for a Claude API request built with the C# SDK. The first is an ordinary `string`. The second is a `List<TextBlockParam>`, where each `TextBlockParam` has its own `Text` and can also take a `CacheControl` for prompt caching. A single property, `System`, can accept both because its type is a nullable union named `MessageCreateParamsSystem?`.

```csharp
System = "Reply in French.",
```

```csharp
System = new List<TextBlockParam> { new() { Text = "Reply in French." } },
```